A customer's Transcripts in Enterprise Frontier Safeguards (EFS) are not a full copy of what the serving company configured. When the customer holds their own bucket and the company runs on Claude Platform, these items are left out:

- the company's system prompt
- tool definitions
- MCP server definitions
- output schemas

This is among the points the company should share with the customer after linking their workspace.